**lbo-model and partially filled templates**

Anthropic's lbo-model skill, in the model-builder agent plugin of the anthropics/financial-services GitHub repository, notes that some leveraged buyout (LBO) templates come partially filled. It tells Claude not to overwrite working formulas unless specifically asked. The skill also observes that templates often use color coding, borders or shading to show which cells need inputs and which need formulas, and it instructs Claude to respect those conventions.